**Q: We reuse one Claude Managed Agents agent definition across many sessions. If I add an MCP server that needs OAuth, does my token get baked into that shared definition?**

No. Claude Managed Agents splits MCP (Model Context Protocol) setup between two places so that secrets stay out of reusable agent definitions. The agent only declares the server with `type`, `name` and `url`, and its `mcp_servers` array has no auth field at all. The OAuth credentials live in a vault, Anthropic's managed credential store, which you attach through `vault_ids` when you create the session.

Agent:

```json
{
  "mcp_servers": [
    { "type": "url", "name": "linear", "url": "https://mcp.linear.app/mcp" }
  ]
}
```

Session create:

```json
{
  "agent": "agent_abc123",
  "environment_id": "env_abc123",
  "vault_ids": ["vlt_abc123"]
}
```